No credential has to be passed when the client is created, since it finds the one that applies on its own. An API key works if `ANTHROPIC_API_KEY` is in the environment or in a local `.env` file. A profile made with `ant auth login` also works, with version 2.0 or later of the `ant` CLI, and so does Workload Identity Federation. This lookup is the standard Anthropic credential chain, and it is how the knowledge-wiki quickstart in the anthropics/claude-quickstarts repository signs in.